Everything on the pre-launch list is ticked for a bicycle-rental app: login with Claude accounts works for the testers, the homepage is set, and the developer has switched to the organization's default workspace. Still, the Claude Console won't send the app to Anthropic. That default workspace is in the EU.

This is a known special case for Sign in with Claude OAuth apps, which are in beta. If your organization's default workspace is in the EU, the Console can't send an app for review, and it can't send a change to an app for review either. Moving to a different workspace doesn't help, because the Console can't send a review from a workspace other than the default one.

The route is to contact Anthropic support at https://support.claude.com/en/articles/9015913-how-to-get-support, both for the first publication and for later changes that need a review.